**Controlling the stored record of an agent's session**

To control the record of a past agent session, review the workspace's API keys and who holds the Developer or Admin role in the Claude Console. To end its storage, delete the session, because Anthropic's servers keep the record up to that point. These are the limits that apply to session history in Claude Managed Agents, a feature in beta.